**`input_audio` and `file` content parts in the OpenAI SDK compatibility layer**

The `input_audio` and `file` content parts are rejected by the Claude API's OpenAI SDK compatibility layer, which lets official OpenAI SDKs call Claude models. Audio inputs and file inputs are not supported there. Unlike most unsupported fields, which the layer ignores without complaint, either of these content parts makes the request return a 400 error, so they need to be removed before the call can go through.